A developer scanning group labels for Claude Opus 5.6 in Anthropic's sample Rate Limits API response finds no group by that name. The model is covered all the same: `claude-opus-5-6` sits beside `claude-opus-5-5` in the `models` list of the entry labeled "Claude Opus 5.5", and the two versions share that entry's limits. Finding a model's group therefore means searching `models`. The label comes from the group's `display_name` field, which is for display only and can omit models that belong to the group.